Sessions pile up unclaimed, a worker process has to be shut down without leaving a mess, or something breaks on the host that executes your agent's tools. In Claude Managed Agents self-hosted sandboxes (beta), you respond by checking how deep the environment's queue is, by bringing sessions and workers to a clean stop, and by correcting common failures. Together these tasks make up monitoring and troubleshooting of self-hosted workers.